"But the link is right there," a comic book collector writes to support, attaching a screenshot of an auction address pasted into the appraisal chat. The Claude API's web fetch tool had returned `url_not_in_prior_context`, which the developer assumed meant the URL was never mentioned. The tool definition explains it:

```json
{
  "type": "web_fetch_20250910",
  "name": "web_fetch",
  "url_sources": { "user_input": { "type": "none" } }
}
```

The `url_sources` parameter controls which origins make a URL fetchable, and this setting turns off user messages. A URL that showed up only in excluded origins produces the same error code as one that never appeared anywhere, so the code alone can't tell the two cases apart. Checking `url_sources` against where the address occurred settles it. Restoring `user_input` to its default, `{"type": "all"}`, makes pasted links count again.